**MethodSeal: two components, a workflow and a hook. Correct?**

Correct. The Claude marketplace listing for the MethodSeal plugin shows two included items. The first is called "experiment" and is described as a "Hashed/sealed experiment workflow framework." The second is a PreToolUse hook, and the listing explains PreToolUse as something that "Runs before a tool call." That second item matches the plugin's overall description, in which you pre-register and hash-seal a methodology and a pre-tool-use hook blocks any edit to the frozen files unless the change is logged in the open first.